**Text crosses between the models; reasoning may not**

Say a Claude model sketches its approach to a refactor purely in thinking blocks and then asks a stronger model for guidance. The stronger model might answer without having seen that approach, although the transcript it reads does include the working model's text so far in the turn. On the way back, whatever the stronger model reasoned through stays behind, and only its written advice arrives. Both limits apply to the executor and advisor roles of the beta advisor tool on Claude Platform.